Some accounts at a construction-estimating software company depend on the product all day while others barely log in, and the customer success lead cannot say which groups fall where. He wants more customers to stay and needs a place to begin. Anthropic's "The Founder's Playbook: Building an AI-Native Startup" says the first step in creating workflow lock-in, the embedding in daily operations that makes a product harder to leave, is asking Claude to map the current customer base by integration depth. For each customer segment, the map identifies which workflows customers have built on top of the product and which integrations they depend on. The guide gives the reason in its Scale stage chapter: the result shows where the product is sticking and where it needs to go deeper.